A landing-page builder published a page that ended halfway through its pricing table. Claude's publish tool takes one `html` string, the tool is a `betaZodTool`, and the Zod schema raised no complaint, because a shortened string is still a string.

In the Claude TypeScript SDK's streaming beta tool runner, a tool input cut off mid-stream, for example by `max_tokens`, can still pass schema validation. Releases of `@anthropic-ai/sdk` before 0.121.0 run that turn's tools anyway. The guard is a `stop_reason` check on each turn:

```typescript
const message = await messageStream.finalMessage();
const hasToolUse = message.content.some((b) => b.type === "tool_use");
if (hasToolUse && message.stop_reason !== "tool_use" && message.stop_reason !== "pause_turn") {
  throw new Error(`tool input cut off by ${message.stop_reason}`);
}
```

The loop should also stop on `refusal` or `schema_enforcement_failed`. A plain text answer that hits `max_tokens` needs no such guard: the runner returns the truncated text as the final message.